Up to two Secrets are deleted, and one is deliberately left alone, when a Helm-based Claude Enterprise MCP tunnel install is cleaned up after a domain or ID fix. Step 1 removes any Secret named `tunnel-setup`. Step 4 removes the former connect token Secret, using the name that you recorded, but it applies only if a new connect token was stored during the correction. If the connect token never changed, that step has no old Secret to delete. The one to preserve is the `mcp-tunnel` Secret.